**Glossary: the identifiers behind Linked billing on the Claude API**

These entries cover the names a developer meets when building on Linked billing, the Claude Platform OAuth beta feature through which a customer's Claude organization, once linked to an OAuth app, can pay for the Claude usage in that app. Endpoints, parameters and behavior can change while the beta lasts.

**Beta header.** A header that gives a request access to experimental features and new model capabilities that are not yet part of the standard Claude API.

**`user-profiles-billing-2026-10-01`.** The beta header value that Linked billing requires. Requests that send `billing_policy` carry it.

**`billing_policy`.** The request field that Linked billing uses to decide whether the app or the customer pays.

**`bill_to` set to `self`.** The setting that assigns a request's cost to the organization that runs the app. Inside a message batch, omitting `billing_policy` leads to the same outcome: the app's organization is billed as usual.

**`errored`.** The result that a single message batch request receives when it was marked for a linked customer to pay. Message Batches can't bill a customer, so such a request is refused.

**`invalid_request_error`.** The error type attached to that `errored` result.

**`/v1/messages/count_tokens`.** The token counting endpoint. When the request has the `user-profiles-billing-2026-10-01` header, this endpoint takes `billing_policy` without complaint and then disregards it.

**Limited to billing customers.** A limit that Anthropic sets on some organizations that pass Claude API access on to their customers. Such an organization must bill every model request to a linked user profile (the record that stands for a customer), so paying for a request itself and using Message Batches are both closed to it.